A product manager works inside a Claude project for an upcoming launch. He wants one side conversation there that Claude won't remember, and he looks for the ghost icon he has seen elsewhere. It isn't on the screen.

The icon starts an incognito chat, a temporary conversation that isn't saved to chat history or memory. Incognito mode is currently available only for chats outside of projects, so the ghost icon doesn't appear when a chat is started within a project.

Inside the project, he can turn memory off for a single chat by opening the "+" menu and turning off "Memory" before sending his first message. Claude won't use or add to memory in that chat. Unlike an incognito chat, it remains in his chat history.